**Q: I'd like my integration to read the comments in Notion and answer inside an existing thread rather than starting a new one. How do those calls work?**

Reading uses `GET /comments`, which lists the comments on a block. The `block_id` parameter is required, and `start_cursor` and `page_size` page through the list.

Writing uses `POST /comments`, and the body decides where the comment lands. The notion-api skill in Anthropic's claude-tag-plugins repository shows two forms: `{parent:{page_id}, rich_text}` comments on a page, and `{discussion_id, rich_text}` replies to a thread. For your case, send the second form. Creating a comment through the Notion API requires the "comment" capability.